**So in the pdf-viewer plugin, if Claude wants to add three highlights and then check them, that has to be four separate tool calls, doesn't it?**

It doesn't. The `interact` tool, which handles all actions after a PDF is opened, takes a `viewUUID` (the viewer identifier returned by `display_pdf`) plus one or more commands. The view-pdf skill in Anthropic's anthropics/knowledge-work-plugins repository tells Claude to batch multiple commands into a single call through the `commands` array, where they run sequentially. It also says to end batches with `get_screenshot`, which captures a page as an image, so that the changes can be verified visually. The highlights and the closing screenshot can therefore travel in one `interact` call.